Overseeing a large earthmoving fleet, a regional operations director knows no team could watch every machine's footage through the night, and she asks what scale automated monitoring has actually reached. According to Anthropic's case study, Presien achieved 24/7 autonomous monitoring with Claude across thousands of machines and millions of data points, with no manual review required. Presien is a physical AI company whose computer vision models run directly on heavy machinery in construction and mining. Those models produce detection events, and Presien's /loop platform, connected to Claude through MCP servers that give Claude access to the stored data, reviews them as they happen around the clock.